**Q: Our bot creates a Slack channel for each new project, and I'd love Claude Tag to have a record for it right away. What do I send?**

Call Set Up Slack Channel in the Claude Tag API, which is a beta for Claude Enterprise organizations only. The request requires two values, both Slack's own: the workspace ID and the channel ID. A channel is set up once Claude Tag holds a settings record for it, and from then on it has an API ID and shows in the API's lists.

Two routes need no code. A person can set the channel up in claude.ai. Claude's first use in the channel also sets it up, and that usually happens when someone adds Claude to the channel in Slack.